Editing a credential in a Claude Tag Bundle is all or nothing: one refused field means that none of the fields in the request gets saved. Omitted fields retain their values, and the credential's identifier stays the same after the edit. When `read_only` is true on a credential, claude.ai is the place to change it. The endpoint in Anthropic's beta organization API is Update Bundle Credential, at `POST /v1/organizations/claude_tag/bundles/{bundle_id}/credentials/{credential_id}`.